**Q: Weird one: I renamed an agent via `ant apply`, and its toolset's permission policy went back to the default. The plan never mentioned it. How?**

Check whether someone deleted that key from the file earlier. With the Anthropic CLI's `ant apply` (`ant` 2.18.0 or later, for Claude Managed Agents), removing a nested key such as a toolset's `default_config` or the `permission_policy` inside it can yield "no change" and keep the old value. Any other update to that resource can then reset the key to its default without the plan showing it.

Neither deleting nor writing `{}` is a reliable reset. Spell out the full value you want, even when it's the default:

```yaml
tools:
  - type: agent_toolset_20260401
    default_config: {permission_policy: {type: auto}}
```